Adding a Model Context Protocol (MCP) server under a name that is already taken at the same scope doesn't work in Claude Code, and `claude mcp add` fails. Someone who added Sentry's server earlier as `sentry` should therefore leave out the add command when setting up OAuth sign-in. Repeating it at local scope ends with the message `MCP server sentry already exists in local config`.